An analyst in a retailer's security operations center (SOC) investigates everything from one console, except Claude, which leaves a blank spot in each case she works. If her team runs the Exaforce Agentic SOC Platform, Exaforce's integration with the Claude Compliance API fills that spot. It ingests activity, chat, and file data into the platform, giving security teams a governed, SOC-ready view of Claude usage in which to monitor, detect, and investigate risky activity alongside their broader security signals.

For a Claude Enterprise organization there are two steps. First, the Primary Owner enables the Compliance API, which no other role can do, and an access key is created; a key made by an Owner is limited to that Owner's organization. Second, she connects using the Exaforce setup guide. Claude Platform customers get activity feed events from the API, without prompts or model responses.